A summer intern has a blank document open and instructions to describe a company for sale on a single sheet without naming it. He doesn't know what sections belong on the page or in what order.

In the Investment Banking plugin from Anthropic's anthropics/financial-services repository on GitHub, the teaser skill defines the layout. A sell-side teaser, the anonymous summary used to test buyer interest before an NDA is signed, is one page, professionally formatted, with five parts. The header comes first. The company description follows in 2-3 sentences, and then the investment highlights in 4-6 bullet points. The financial summary appears next as a table or a set of key metrics. The page ends with the transaction overview, also 2-3 sentences long. All five parts have to fit on that one page.